**One handle for reading messages and steering a session**

A TypeScript Agent SDK program reads a session's messages and controls that session through a single value. The value is an async generator of `SDKMessage` items that works with `for await`, and it also has methods for control and inspection. Calling `query()` produces it, and its type is `Query`, an extension of `AsyncGenerator<SDKMessage, void>`.

```typescript
import { query } from "@anthropic-ai/claude-agent-sdk";

const q = query({ prompt: "Analyze this code" });
const models = await q.supportedModels();
for await (const message of q) {
  console.log(message);
}
```